**User and system messages for trusted files**

A user message in the Claude API can hold a file that the user expects Claude to follow. A `role: "system"` message, on a model that accepts system messages, can hold an instruction file that only the operator controls. Load that operator file once, and append each updated version as it appears. On models with preserved thinking, such as Claude Opus 5.6, rewording the earlier system message would make the thinking after it invalid.